**Is there an API call that shows how many people in our company actually use Claude each day?**

Yes, if your organization is on a Claude Enterprise plan. The Claude API has an endpoint called Get Activity Summaries, at `GET /v1/organizations/analytics/summaries`, that reports organization-wide activity for a date range you choose. Its figures cover active users, assigned seats, pending invitations and adoption rates.

Two conditions apply before the call will work. The endpoint is offered only to organizations on the Claude Enterprise plan, and the API key you send must carry the `read:analytics` scope. A minimal request names the first day you want:

```
GET /v1/organizations/analytics/summaries?starting_date=2026-01-15
```